A fitness-coaching app is choosing which Claude model will build its multi-week training plans. One requirement is fixed: while the agent works through many lookups, the athlete must see short notes, and the code must be able to prod the agent when it goes silent.

On the Claude API, that is the quiet-agent reminder pattern, which counts silent tool-calling steps using progress updates (beta header `thinking-display-updates-2026-08-18`) and then sends a short-lived system message. The listed models are:

- Sonnet: `claude-sonnet-5-6`, `claude-sonnet-5-5`
- Opus: `claude-opus-5-6`, `claude-opus-5-5`
- Mythos: `claude-mythos-5-2`, `claude-mythos-5-1`
- Fable: `claude-fable-5-2`, `claude-fable-5-1`, `claude-fable-5`

The feature is in beta. It is eligible for zero data retention (ZDR), though restrictions apply to Covered Models. If the team picks Claude Sonnet 5.5, the cap of two or three reminders matters, because that model can read frequent text after tool results as a prompt injection.